**Decision guide: a setting is missing from the Compliance API effective settings response**

To retrieve an organization's effective settings through the Claude Compliance API, a caller uses the "Get effective organization settings" endpoint, `GET /v1/compliance/organizations/{organization_id}/settings`. The returned list does not always contain every setting, and these questions help explain a gap.

**1. Is the setting HIPAA compliance or Access Transparency?**
Neither should be missing. Both are always included in the response.

**2. Can the organization's administrators change the setting?**
If they cannot, the setting is omitted from the list. Two examples are a setting that Anthropic policy controls and a setting that is not available to the organization.

**3. Does the setting report a compliance arrangement with Anthropic?**
Settings of this kind are the exception to the omission rule in question 2. HIPAA compliance and Access Transparency belong to this group. Other settings in the group are reported according to whether the organization is a Claude Console or a Claude Enterprise organization.

**4. Is the setting `smart_reports_attribution_enabled`?**
This setting has an additional reason to be absent. It can be left out when the API key was not created in the organization being requested. Check where the key was created before drawing a conclusion, because the absence of `smart_reports_attribution_enabled` does not mean that the setting is off.